`context_management.edits` is the request field that lists context editing strategies on the Claude API. Context editing clears stale content from an agent's transcript. It is a beta, so the call goes through `client.beta.messages.*` with the beta `context-management-2025-06-27`. Two strategy types exist: `clear_tool_uses_20250919` clears old tool results, and `clear_thinking_20251015` clears thinking blocks. This request fragment selects the first one:

```json
{
  "context_management": {
    "edits": [{"type": "clear_tool_uses_20250919"}]
  }
}
```